Claude Tag, Anthropic's product for working with Claude in Slack, lets people delegate tasks by tagging @Claude. In a Slack channel that Claude has been given access to, anyone can tag it and hand over a task, then get on with other work. When Anthropic announced it on June 23, 2026, Claude Tag was in beta for Team and Enterprise customers.